Yuki, a front-end freelancer, returned to a laptop she hadn't used in a while and found all her custom Zed shortcuts gone. Her carefully commented keybindings file now held a single entry. The last thing she remembered doing was a Claude Code setup step that had reported success.

An older version of Claude Code's `/terminal-setup` command explains this. Before v2.1.247, it couldn't parse a Zed keymap that used `//` comments or trailing commas. It replaced the entire `keymap.json` with only its own binding and still reported the binding as installed.

Yuki can restore the replaced keymap from the `.bak` backup file. From v2.1.247, `/terminal-setup` allows comments and trailing commas when it parses the keymap, and when it can't complete the update it leaves the file unchanged and prints the keybinding block to add by hand.